**Q: We want a person to approve database deletes that Claude requests. Where does that check belong, given that some of our services already use the tool runner?**

Prefer a manual agentic loop on the Claude API, and gate inline before calling the function. Services already on the tool runner (beta), which executes functions automatically, need an SDK-specific gate:

- **TypeScript and PHP:** `pushMessages` stops the functions only if you push a `tool_result` for every call.
- **Java:** `runner.setNextParams(...)` stops the function.
- **Ruby:** use `runner.feed_messages` inside `each_message`, and count those turns yourself, since `max_iterations` doesn't.
- **Python:** `runner.append_messages` doesn't stop it. Call `runner.close()`, then `break`.
- **C#:** gate in `Run` and return a "user declined" result.
- **Go:** gate in the tool's handler.